The Zoom Reports API provides historical data, so the partner-built Zoom plugin's guide "Retrieve Meeting Details and Subscribe to Events" marks its latency as not applicable. The guide gives it account-level scope and low setup complexity, and names batch processing and analytics as its best uses. Historical analysis needs only the `zoom-rest-api` skill: get the meeting, then poll reports after the meeting ends. The guide's example fetches the participant report this way:

```javascript
  const response = await axios.get(
    `https://api.zoom.us/v2/report/meetings/${meetingId}/participants`,
    { headers: { 'Authorization': `Bearer ${token}` } }
  );
```